A back end that sends requests to `auth.claude.com` in a Claude Platform OAuth (beta) integration, such as Linked billing, can authenticate them using a token that the developer's identity provider issued. The choice of provider is open, since any issuer that supports OpenID Connect works. The mechanism through which the back end uses such a token is Workload Identity Federation.